**Support staff keep rewriting the same instructions**

Marta maintains a Model Context Protocol (MCP) server that her company's support staff use with Claude. Every agent types their own version of the same request, and a shared text file of "wordings that worked" has grown messy. She wants the good instructions to live in one place, ready for anyone to pick up.

MCP prompts fit this need. A prompt in an MCP server is a pre-built, high-quality set of instructions defined by the server's author. Clients, the applications that connect to the server, can use these prompts instead of writing their own from scratch. Marta turns each proven wording into a prompt on her server, where it works as a carefully crafted template that gives better results than what users might come up with on their own.